**We launched a feature this morning, traffic jumped, and the Claude API began returning 429s at maybe half our token allowance. Bug?**

Probably not. The likely cause is a ramp limit, which caps how fast your organization's token usage on a model can grow. After a sharp increase in usage, the Claude API can return a 429 error even though you're below your input tokens per minute (ITPM) and output tokens per minute (OTPM) rate limits. A launch-day jump fits that pattern, and a burst of requests packed into a few seconds can also count as a sharp increase. Ramp limits can apply to any model. On the Messages API, you can confirm the cause: `error.details.error_code` is `ramp_limit_exceeded`.